**Q: Claude Code won't launch on our Linux box. It says its temporary directory "could not be created". One colleague sees ENOSPC, another sees EDQUOT. Same fix?**

Not quite. Both concern the private temp directory Claude Code creates at startup on macOS and Linux. The first looks like this:

```text
Claude Code's temporary directory /tmp/claude-501 could not be created: the volume holding /tmp is full (ENOSPC).
```

Here the volume is full, so free disk space on the volume the message names, or set the `CLAUDE_CODE_TMPDIR` environment variable to a directory on another volume.

The second says `your disk quota on the volume holding /tmp is used up (EDQUOT)`. That colleague should delete their own unneeded files on that volume. Then start Claude Code again.